**Am I right that Claude is part of YMCA South Australia's official strategy, and not just a tool a few staff picked up?**

Yes. Anthropic's case study on YMCA South Australia reports that Claude is formally embedded in the nonprofit's FY27–30 organizational strategy. That strategy also includes a more integrated data foundation. The organization's use of Claude did begin informally, with one team member using it personally, and the use cases expanded from there. Implementation then moved in phases: personal adoption to prove value, an organizational rollout on Claude for Nonprofits with SSO (single sign-on) enforcement and domain capture, and ongoing infrastructure work including custom skills, MCP integrations, and an AI Acceptable Use Policy.